`sc-store-designer` is the agent in the Claude marketplace plugin StoreConnect Agent Skills intended for a new store or a major redesign. It plans builds and redesigns, coordinates content, data, theme and quality work, and defines a safe implementation sequence. A second agent, `sc-theme-developer`, serves storefront theme and frontend work by implementing StoreConnect Liquid templates, theme assets, forms, components, controllers and styling.